Looking for a machine name on the individual datapoints of Claude Code's OpenTelemetry metrics won't turn up the built-in host attributes, because Claude Code writes them to the resource block instead. That block, on metrics, events, and traces (beta), holds `host.name` with the host name and `host.id` with the machine ID. The two appear only when the session runs Claude Code v2.1.326 or later with `OTEL_RESOURCE_INCLUDE_HOST` set to `1`.